A regional furniture retailer runs an inventory assistant on self-hosted Claude Managed Agents. An upgrade went badly, so the operator redeployed the previous release. Helm reported success, and store managers are asking when they can use the assistant again. The operator wants evidence first.

The final check of a rollback, meaning the return to the release that ran before the upgrade, is a live test:

1. Restart any port-forward and any workers that you stopped during the outage.
2. Start a session.
3. Ask the agent to run a command.

Clients, such as the retailer's store app, stay stopped during this test. If the command runs, the operator starts them again. If the test fails, or any earlier rollback step failed, the next move is to troubleshoot the deployment.